Finding every pipeline and stage for HubSpot deals or tickets takes a single `GET` with `deals` or `tickets` filled in as the type. Building a new pipeline takes a `POST` whose body has three keys, and working with the stages of an existing pipeline means appending its ID and `/stages` to the path. Together these calls belong to HubSpot's v3 Pipelines API, described by the `hubspot` plugin in Anthropic's `claude-tag-plugins` repository.

```
# all pipelines and stages
GET /crm/v3/pipelines/{type}

# create a pipeline
POST /crm/v3/pipelines/{type}
Body: {label, displayOrder, stages}

# stages of one pipeline
/crm/v3/pipelines/{type}/{id}/stages
```